Cowork, according to the skill-creator skill in anthropics/claude-plugins-official, gives Claude subagents. As a result, the skill's main workflow for testing a new or revised skill all works there, including spawning test cases in parallel, running baselines and grading. One allowance is made: if Claude runs into severe problems with timeouts, it is OK to run the test prompts in series instead of in parallel.